When a Claude model writes a reply, there is a body of text it can refer to: the conversation so far and the reply it is in the middle of producing. That body of text works like a "working memory," and it is separate from the large training corpus from which the model learned. On Claude Platform, this working memory is named the context window, and the generated response occupies room in it just as the input does.